A mobile developer starts a task that touches two codebases: an open-source library on github.com and the company's app, which lives on GitHub Enterprise Server. The task won't start, and even the library never gets cloned.

His company runs Claude Code cloud sessions on its own runners through a self-hosted environment (public beta on Team and Enterprise plans), and those runners use the Anthropic git proxy, in which Anthropic serves git for sessions. A session with even one repository on a host other than github.com isn't served at all, and that includes its github.com repositories. On Claude Code v2.1.267 or later, the runner logs a `[runner:warn]` line containing `the server withheld Anthropic-managed git for this session`.

The operator fixes this by turning `--use-anthropic-git-proxy` off for that environment's runners. They then need their own git credentials, which work with any git host.